Section 10.4, Protocol Amendment History, of FDA-Clinical-Protocol-Template.md in Anthropic's anthropics/healthcare repository is a table with four columns: Version, Date, Description of Change and Brief Rationale. It is intended to capture changes of protocol versions approved by an Institutional Review Board (IRB). A separate Summary of Changes table for the current amendment is located in the Protocol Title Page.